**GitHub's token subject comes in several formats**

Since GitHub Actions does not write a token's `sub` (subject) in one fixed format, `subject_prefix` is the wrong basis for an Anthropic workload identity federation rule. Identify the workload by repository ID, owner ID, branch ref and event instead, and have the workflow request the audience that the rule expects. In the Python SDK, those conditions go under `claims` in the `match` argument of the Claude Admin API's `client.beta.organization.federation.rules.create`:

```python
match={
    "audience": "https://api.anthropic.com",
    "claims": {
        "repository_id": "<repo-id>",
        "repository_owner_id": "<owner-id>",
        "ref": "refs/heads/main",
        "event_name": "push",
    },
},
```